# Troubleshooting: a ticket reached a route you did not expect

**Applies to:** the Python `route()` function in the Claude Cookbook notebook "Basic workflows" (December 19, 2024). It implements routing, where a selector LLM call assigns an input to one of several specialist prompts called routes.

**Symptom.** You assumed a feature question would go to the product specialist, but another team was chosen. The notebook's own run has a case like this. In its third test ticket, Mike asked how to bulk export all his project data to Excel, and the ticket was assigned to `technical` even though `product` was among the options, together with `billing` and `account`.

**Where to look.** The function prints three things before it returns the reply written with the chosen specialist prompt:

1. The available routes, which show what the selector could choose from.
2. A "Routing Analysis," which holds the selector's reasoning.
3. The selected route.

For Mike's ticket the first and last of these read:

```text
Available routes: ['billing', 'technical', 'account', 'product']
Selected route: technical
```

**Reading the analysis.** Between those lines, the selector described the ticket as "clearly a technical/how-to question about product functionality." It noted that Mike wanted specific instructions and had already looked through documentation. It treated the words "export," "data" and "bulk export" as strong signs of a technical support matter, and it concluded that explaining the export process needed technical knowledge, which set the ticket apart from billing, account or general product inquiries.

**What the selector sees.** Its prompt receives the route names through `list(routes.keys())` and the ticket text, and asks it to consider key terms, user intent and urgency level. The specialist prompts themselves are not part of that call.